Two teams at a furniture retailer keep their agent definitions in version control. The returns team syncs files with a command-line tool, and the delivery team uses infrastructure tooling. A new hire offers to upgrade both agents' models with a quick Python script.

For agents managed as code in Claude Managed Agents (beta), the new `model` object, meaning the model's ID plus each chosen setting, goes in the definition that the tool reads. The returns team uses `ant apply`, so the object belongs in the agent's file. The delivery team uses the Terraform provider, so it belongs in the agent's resource.

The script would hurt each team differently. After an update made any other way, the next `ant apply` refuses to run, which blocks the returns team. The next `terraform apply` does run, and it changes the delivery agent's model back to the one in the resource.